A focused skill is a custom Claude skill that covers one workflow instead of trying to do everything. Anthropic recommends creating a separate skill for each different workflow, because multiple focused skills compose better than one large skill. Skills give Claude specialized knowledge and workflows through a skill.md file, require code execution to be enabled, and are available on Free, Pro, Max, Ultra, Team and Enterprise plans.